Before Claude submits a form, sends a message, downloads a file, or does anything else consequential in the browser, a separate check can compare the action with the user's original request and block it if the two don't match. That check lets Claude proceed through a task without asking permission at each step. It applies when a user of the Claude in Chrome extension chooses "automatically approve".